A comics marketplace has an import script that adds one agent note per issue. Today the script fails on every new issue, and the pricing agent can't save new files either, yet corrections to older notes go through normally.

The pattern matches a full memory store. In Claude Managed Agents (memory stores are in beta), a store holds at most 10,000 memories. At that limit, writes to new memories fail by both routes: direct calls to `POST /v1/memory_stores/{memory_store_id}/memories` (in the CLI, `ant beta:memory-stores:memories create`) and the agent's file writes to unmapped paths. Existing memories remain readable and editable, which is why the corrections still work.

To recover, the developer can delete stale memories with `ant beta:memory-stores:memories delete`, or attach a fresh store for new content and keep the original attached with `read_only` access. Each store has its own 10,000-memory limit.